A developer who has set up an `ant auth login` profile, or exported `ANTHROPIC_API_KEY` in the environment, already has what the Anthropic PHP SDK needs to authenticate to the Claude API. Either kind of configured credential is picked up when the client is constructed, so the constructor call stays empty. The class that does this is `Anthropic\Client`:

```php
use Anthropic\Client;

$client = new Client();
```